**File uploads and connectors in campus Claude use**

More than half of Claude conversations at one university included uploaded files rather than text-only prompts, Anthropic's case study reported. Connectors linking Claude to tools like Microsoft 365, Confluence and Jira were also taken up quickly there. The university is Syracuse, and the observation about connectors came from Ryan Elstad, who serves as Senior Director and Architect on its Data and AI team.